An AWS access key ID, secret access key and session token are the credentials used to list Managed Agents deployment runs on Claude Platform on AWS. They take the place of the `Authorization: Bearer $ANTHROPIC_API_KEY` header that the Claude API expects. In curl, three options do the work:

```bash
--aws-sigv4 "aws:amz:$AWS_REGION:aws-external-anthropic" \
--user "$AWS_ACCESS_KEY_ID:$AWS_SECRET_ACCESS_KEY" \
-H "x-amz-security-token: $AWS_SESSION_TOKEN"
```

Added to a GET on `https://aws-external-anthropic.$AWS_REGION.api.aws/v1/deployment_runs`, these options sign the beta List Deployment Runs request with AWS SigV4.